**What is the anthropics/life-sciences repo on GitHub actually for?**

It holds the Life Sciences Marketplace for Claude Code, a collection of skills aimed at life sciences research. The repository's README defines skills as "domain-specific workflows that extend Claude's expertise." In practice, you add the marketplace to Claude Code and then install individual skills from it as plugins. The skills it lists deal with writing clinical trial protocols, choosing scientific problems, forecasting whether a registered trial will meet its goal, and validating designed protein binders. The repository has been refocused on skills, so MCP connector plugins are no longer part of it.